The infringement-triage skill in the ip-legal plugin of Anthropic's claude-for-legal repository has a record-keeping step in addition to writing its triage memo, the flag list of factors cutting for and against infringement. If a matter is active, the skill tells Claude to append a one-line entry to that matter's `history.md` file. The instruction is conditional on an active matter.